A person who runs a retrieve or list command with Anthropic's `ant` CLI at a terminal may see interactive output without having asked for it. That behavior dates from 2026-04-23, when release 1.3.0 changed what those commands use by default while connected to a TTY (a terminal device). The format chosen as the default is called the interactive explore format.